Anthropic's 2026 Agentic Coding Trends Report makes two claims about the benefits of adopting AI coding agents. First, teams that master agent coordination across the software development lifecycle can ship features in hours instead of days. Second, companies that extend agentic coding beyond engineering teams to less technical roles stand to unlock productivity gains across their entire organization.